**Two contrasts that define Math Olympiad: a comparison**

The marketplace description of Math Olympiad, a Claude plugin listed on claude.com, is built around two contrasts. The plugin is meant for competition math problems of the kind set in the USAMO, the Putnam and the IMO, and each contrast sets the approach it claims against an alternative.

| Question | What the listing says Math Olympiad uses | The alternative it is set against |
|---|---|---|
| How is a proof checked? | Adversarial verification | Self-verification |
| What is preferred when a solution is in doubt? | Calibrated abstention | Bluffing |

**First contrast: the checking of proofs.** Self-verification is a solver's review of its own work. According to the listing, that kind of review misses things, and Math Olympiad's adversarial verification is meant to catch them. The attack on a proof comes from fresh-context verifiers, meaning checkers that start from a new context, and they go after the proof by looking for specific failure patterns.

**Second contrast: the response to uncertainty.** To bluff is to offer an answer with more confidence than it deserves. To abstain is to withhold an answer, and abstaining in a calibrated way means withholding it in line with how uncertain the result really is. Between the two, the listing states that the plugin favors calibrated abstention.

The full description on the marketplace page reads: "Solve competition math (IMO, Putnam, USAMO) with adversarial verification that catches what self-verification misses. Fresh-context verifiers attack proofs with specific failure patterns. Calibrated abstention over bluffing." The first two sentences cover the subject matter and the verification method, and the third gives the plugin's stated stance on uncertain answers.